**Q: Am I right that if the seasonal math in the inventory-planner skill spits out something wild, like 4x, it gets flagged to me rather than quietly baked into the order?**

Yes. Anthropic's Small Business plugin has the inventory-planner skill tell Claude to show the owner any seasonal factor above 3x or below 0.3x instead of applying it silently. A seasonal factor is the multiplier, computed from last year's sales, that scales the 28-day sales rate for the coming season. According to the skill, factors that extreme usually point to a promotion, a stockout or a one-time event in last year's data rather than a real season. A 4x result is past the upper limit, so it belongs in front of the owner.